**Glossary: terms that decide whether you can reach a Claude model**

**Certificate pin.** A client rule that accepts only a particular certificate. Remove pins on leaf or intermediate certificates for `api.anthropic.com`, `platform.claude.com` and `claude.ai`, because the certificates for those hosts are changing.

**Claude Opus 5.5.** An example of a model with no data retention requirement. Choosing it lets an organization stay on zero data retention without turning on 30-day retention.

**Claude Opus 5.6.** A model for which an organization that wants zero data retention can check whether eligibility under Legacy ZDR is available to it.

**Enterprise Frontier Safeguards.** A way to maintain zero data retention after the Claude API replies, "In order to access this model, your organization or workspace must have data retention enabled." Qualification is required, so it is not an option for every organization.

**Legacy ZDR.** Short for legacy zero data retention. Holding such an arrangement is no guarantee of access to every model: one that requires 30-day retention may fall outside it, and calls to that model are then refused.

**P-384.** The elliptic curve, also named `secp384r1`, used by the keys that the three hosts above are moving to. The majority of clients will work unchanged. Even so, confirm now that your own client or proxy can handle it.

**30-day data retention.** A condition of use for some Claude models. Such a model becomes callable from a workspace where 30-day retention is enabled. The setting applies to the workspace as a whole, which means that requests from it to any other model are covered as well.